**On Bedrock with Claude Opus 4.8: can I drop a system message into the middle of a conversation?**

*A colleague says that's first-party API only and gated behind a beta.*

Your colleague is mistaken on both points. Mid-conversation system messages are system messages sent partway through a conversation. On July 15, 2026, Anthropic corrected its earlier availability notes and stated that the feature required no beta header. The corrected availability was:

- **Models:** Claude Opus 4.8, Claude Fable 5, and Claude Mythos 5
- **Platforms:** the Claude API, Claude in Amazon Bedrock, and Claude Models on Google Cloud (Google managed)

Claude Opus 4.8 on Claude in Amazon Bedrock appears on both lists, so your combination was covered.